A two-person protein engineering startup owns only thin laptops. One founder needs graphics-card power for a model run and has been renting machines by hand, then copying results back into her chat with Claude.

Claude Science has no GPUs in Anthropic's cloud, its default place to run code. For cloud GPUs, the Claude Directory offers a plugin for Modal at claude.ai/directory/modal. The founder should know where the cost lands before she starts, because usage is billed to her Modal workspace.

Her plan determines who takes the first step. On Team and Enterprise plans, an Owner adds the Modal plugin first. The startup is on a Team plan and her cofounder is the Owner, so he adds the plugin before she uses it for her Claude Science job.